A podcast-transcription company emails a table of tokens per model per day, with one line for every date. It was built on the legacy Usage and Cost API, and the team wants the same table from the newer endpoints.

With the Usage and Cost Analytics API (in beta), request daily buckets with the same grouping and page through with `limit=1000`. The Python SDK handles the paging:

```python
client = anthropic.Anthropic()

rows = client.beta.organization.analytics.usage.list(
    starting_at="2026-09-01T00:00:00Z",
    ending_at="2026-09-08T00:00:00Z",
    time_bucket_width="1d",
    group_by=["model"],
    limit=1000,
)

for row in rows:
    print(f"{row.starting_at} {row.group.model}: {row.usage.total_tokens}")
```

This call leaves ordering at its default; adding the query parameters `order_by=time&order=asc` returns days chronologically. Next, group rows by `starting_at` and fill in zeros for missing days, since combinations without usage have no row. Skip the zero fill for recent days, whose data might not have arrived, as refreshes can take up to 24 hours.